**Q: Why does my Python agent complain that Claude Code isn't found? I thought the Claude Agent SDK was a self-contained library that did everything inside my own process.**

It doesn't work that way. The Python Agent SDK starts the Claude Code CLI, the `claude` command-line program, as a subprocess, which is a separate process launched by your application. Connecting therefore depends on the SDK locating a `claude` executable.

If it can't locate one, the connection attempt fails with a `CLINotFoundError`. That exception tells you the SDK had no executable to launch. Check that Claude Code is installed, that any `cli_path` you set in `ClaudeAgentOptions` is correct, and that `claude` is reachable from the environment your application runs in.